Claude Desktop's `deploymentMode` key, read since version 4.16336.0, replaces `disableDeploymentModeChooser`, the older boolean that hides Claude.ai sign-in on third-party deployments. The value `3p` takes the place of the old key's `true`. Where both keys are set, `deploymentMode` with `3p` or `1p` wins. A bootstrap server, which returns configuration to the app, can change `disableDeploymentModeChooser`, but it cannot change `deploymentMode`.